**Stop guessing at tool names**

A developer building a trail conditions assistant for hikers adds one of Anthropic's predefined tools. The Claude API returns a 400 error containing `does not support tool types`, so he writes a loop that tries dated type names one after another until a request succeeds.

The loop is unnecessary, because the error already holds the answer: the message lists the types that the model accepts after `Did you mean one of`. Printing the full message shows him what to send.

He had seen this wording only in a computer use example, where Claude Opus 5.5 on the Claude API begins its `invalid_request_error` with:

```text
'claude-opus-5-5' does not support tool types: computer_20251124.
```

The message is not limited to computer use. The Claude API returns it for any Anthropic-defined tool type that the model doesn't support, so the same reading habit applies to his tool.